`not_found` and `invalid_path` are errors the Claude Academy connector can return when Claude opens a URL. The connector reads an item by the path of the link it is given, such as `/tutorials/…`, `/courses/…`, or `/use-cases/…` on academy.claude.com, or by the full URL starting with `https://`. A typo produces `not_found`. To recover from either error, check the link, or search first and use the URL from a result.